**Q: The field is called `subject_prefix`, so I entered `system:serviceaccount:prod:` expecting it to cover everything in prod. It matches nothing. Why?**

Despite the name, `subject_prefix` in a Workload Identity Federation rule for the Claude API is an exact match unless the value ends in `*`. The rule uses it to test an incoming JWT's subject, and your value has no trailing asterisk, so only that literal string would pass.

Exact match for one workload:

```
system:serviceaccount:prod:worker
```

Prefix match, made by the trailing `*`:

```
system:serviceaccount:prod:*
```

Use the second form to cover subjects that begin with that text.